**`zoom`, cropping and aspect ratio as remedies for near misses**

`zoom` is the member of Claude's `computer_toolset_20260801` computer use toolset that shows Claude a screen region at full resolution. Leaving it enabled and implementing it is one remedy when clicks reach the right area but miss the target. Such misses usually trace to a very small target, to detail lost while downscaling a 4K or larger source, or to a distorted aspect ratio. The other remedies act on the screenshot itself: capture at lower DPI or crop to the relevant region, and preserve the aspect ratio whenever you resize.